# Timeline: Firecrawl's Adoption of Claude Tag

Firecrawl, a software startup, adopted Claude Tag, Anthropic's agent for team channels, in the steps below, as reported in Anthropic's case study.

**January.** Firecrawl built a Claude-powered bot for its support system. In the period before Claude Tag, engineers used Claude Code and teammates kept their own Claude chats. Most of this work was visible to one person only. According to cofounder and Chief Growth Officer Eric Ciarla, the rest of the team saw just the answer or pull request that someone chose to share. Anyone inheriting the work had to rebuild its background, assumptions and failed attempts.

**Late June 2026.** The company started shifting work from its bot to Claude Tag, one workflow at a time. Claude Tag could read a whole Slack thread and post its work back there, which the bot couldn't do, and Firecrawl doesn't have to maintain the sandboxes Claude Tag runs in. The bot stayed in service only for jobs wired into the support system.

**September.** Within two days of the release of Claude Opus 5.5, which has a 1M-token context window, Firecrawl switched Claude Tag to it from Claude Opus 5. The case study's reasons are that Claude Opus 5.5 is faster, does better work and costs less to run.

**September 15.** Ciarla tagged @Claude on a screenshot in #ai-engineers that showed divider lines spilling into Firecrawl's navigation. Claude traced the fault to four settings cards and opened a pull request after 9 minutes 30 seconds, with 127 unit tests passing. Ciarla reviewed and merged it less than 18 minutes after his post.

**October.** Claude opened 310 pull requests through Claude Tag, and the team merged 252.

**November 5.** Of 773 pull requests opened since late June, the team had reviewed and merged 620, about 80%, averaging more than 30 merged changes a week.